**One list for a configuration repository**

Wei, a platform engineer, keeps snapshots of his organization's Claude Platform resources in a repository of YAML files. He wants the output of a list command from Anthropic's `ant` CLI to arrive as a single list that his parser loads in one step.

Version 2.17.0 of the CLI, released on 2026-12-07, provided this: it began printing lists as one YAML list with `--format yaml`. Wei adds that flag to his list commands on 2.17.0 or later.

Two other additions in the release help with the same job. The CLI started listing environment variables in `--help` and in the man page, which he can consult while configuring the scheduled run:

```sh
ant --help
```

It also added a `user_profile_ids` filter for listing workspaces, which narrows a workspace snapshot by user profile ID.